An overall score can rise while one case gets worse, and spotting that takes a per-case view across rounds. When a Claude-powered app is hill-climbed (edited and rescored repeatedly on a fixed eval), the report builder, whether full or lite, derives such a view: every round gets a column, and each value is a case's mean on the primary metric. In the default working directory the result is `trajectory/scores.tsv`.